The `vaadin-form-layout` skill, one of the skills in the Vaadin Skills plugin for Claude, builds the visual structure and layout of a form, an entity editor or a data-entry view in Vaadin Flow (Java). It works from any kind of specification, whether that is a Figma URL, a screenshot, text or a prompt.